`thread_unsupported_request` is an HTTP 400 error code from the Claude Messages API (`POST /v1/messages`). It means that the request combines `thread` with a request field or an organization setting that Threads do not support. The error's `unsupported` value, when present, names the field or setting. Send the full conversation without `thread`, or change that field.